# How to delete a Plugin installation setting with curl

These steps use the Remove Plugin Installation Setting endpoint of the Claude Plugins API, which deletes an organization-owned Plugin's own installation setting for one target. The Plugins API is limited to Claude Enterprise organizations; Claude Platform (Claude Console) organizations and those with HIPAA readiness enabled do not have it.

1. **Get the right key.** The endpoint accepts an Admin API key that has the `write:plugins` scope. Put it in `ANTHROPIC_API_KEY`.
2. **Set the path values.** `PLUGIN_ID` holds the Plugin's `plugin_` ID. `TARGET` holds `organization` or the `rbac_group_` ID of an RBAC Group.
3. **Choose the headers.** You may send `anthropic-beta: ce-plugins-2026-09-01`, but you don't have to. If you leave it out, the request must include `anthropic-version`, as the command below does.
4. **Send the request.**

```bash
curl https://api.anthropic.com/v1/organizations/plugins/$PLUGIN_ID/installation_settings/$TARGET \
    -X DELETE \
    -H 'anthropic-version: 2026-10-21' \
    -H "Authorization: Bearer $ANTHROPIC_API_KEY"
```

5. **Read the confirmation.** A 200 response carries a `BetaDeletedPluginInstallationSetting` object. It has no ID for the removed setting and identifies it by Plugin and target instead. The three fields are `type`, which is always `plugin_installation_setting_deleted`; `plugin_id`; and `target`, which says whose setting was removed. With `TARGET` set to `organization`, the body looks like this:

```json
{
  "plugin_id": "plugin_01JyHfbRkZvD1gW7oTqXc3Ne",
  "target": {
    "type": "organization"
  },
  "type": "plugin_installation_setting_deleted"
}
```